# Where each setting lives in a Claude Messages API request

Raw HTTP callers have no SDK to arrange fields for them, so the nesting has to be right by hand. Related settings do not always share a parent object.

Thinking is configured in two separate places. The mode and `display` belong to the `thinking` object, while `effort` belongs to a sibling top-level object named `output_config`:

```json
{
  "model": "claude-opus-5-6",
  "max_tokens": 16000,
  "thinking": {"type": "adaptive", "display": "summarized"},
  "output_config": {"effort": "high"},
  "messages": [{"role": "user", "content": "What is 27 * 453?"}]
}
```

Setting `high` here is a real change, because Claude Opus 5.6 defaults to `medium`, like Claude Sonnet 5.6 and Claude Opus 5.5. Claude Opus 5 defaults to `high`. The three `medium` models always think and answer a thinking budget with a 400, which leaves effort as the control for depth.

On models older than Opus 4.6 and Sonnet 4.6, the depth setting sits inside `thinking` instead: `{"type": "enabled", "budget_tokens": N}`, where N is at least 1024 and below `max_tokens`.

Refusal fallbacks, a beta feature that re-runs a request declined by Claude Fable 5.2 on another model, span the body and the headers. The POST goes to `https://api.anthropic.com/v1/messages` with these headers:

```
Content-Type: application/json
x-api-key: $ANTHROPIC_API_KEY
anthropic-version: 2026-10-21
anthropic-beta: server-side-fallback-2026-07-01
```

In the body, `fallbacks` is a top-level field next to `model`:

```json
{
  "model": "claude-fable-5-2",
  "max_tokens": 16000,
  "fallbacks": [{"model": "claude-opus-4-8"}],
  "messages": [{"role": "user", "content": "Hello"}]
}
```

That second body is not usable everywhere: the Batches API rejects `fallbacks`, and Amazon Bedrock, Vertex AI and Microsoft Foundry do not offer it.